An issuer URL and a key set file come from the deployment, while an exact URL and a list of scope names describe the MCP server. Those items are collected before any realm is created for a self-hosted Claude Managed Agents deployment's workload authorization grants. The environment matters too: clock drift between the deployment's servers and the authorization server stays under 30 seconds, and the authorization server answers over `https` without redirecting. Together these are the prerequisites for the Keycloak setup.